A 90% cut in operational work time and a 15% rise in customer return on ad spend (ROAS) are the figures Anthropic reports for one digital advertising customer. That customer is Advolve, a small AI-native company whose platform relies on Claude to automate digital customer acquisition. According to the case study, the 15% gain refers to the ROAS of Advolve's customers.